"Should I write a range or an exact number?" asks a new hire updating the Claude dependency for a climbing-gym route-description app. The answer is whichever style the file already uses, and the `anthropic` Python SDK 1.x has a form for each.

A range is written `anthropic>=1,<2`. A compatible-release specifier is `anthropic~=1.0`, or `^1.0` in Poetry. A project that pins exactly writes `anthropic==<latest 1.x>`, filling in the newest published 1.x release, which `pip index versions anthropic` lists.

Extras, the optional dependency groups named in square brackets, are unchanged: `anthropic[bedrock]`, `[vertex]` and `[aiohttp]` keep their names. If the app reaches Claude through Bedrock and uses ranges, the line becomes:

```
anthropic[bedrock]>=1,<2
```

The project needs Python 3.10 or newer for 1.x, and its lockfile should be regenerated after the edit.